**Case study: a slower-than-expected code generator on Claude Sonnet 4.6**

A team built a Python tool on the Messages API that generates boilerplate code, and responses took longer than planned. Their requests contained no `output_config.effort`, the setting that controls how many tokens Claude spends. Claude Sonnet 4.6 defaults to `high`, so every request ran at that level. Setting effort explicitly on this model avoids such unexpected latency.

The team weighed four levels for Claude Sonnet 4.6:

- `low` serves high-volume or latency-sensitive workloads, and it suits chat and non-coding use cases.
- `medium` is the recommended level, with the best balance of speed, cost and performance for most applications, including agentic coding, tool-heavy workflows and code generation.
- `high` is for complex reasoning and tasks where quality matters more than speed or cost.
- `max` is for the absolute highest capability with no constraints on token spending.

Code generation pointed to `medium`:

```python
client = anthropic.Anthropic()

response = client.messages.create(
    model="claude-sonnet-4-6",
    max_tokens=4096,
    messages=[{"role": "user", "content": "Write a Python class that parses CSV rows"}],
    output_config={"effort": "medium"},
)

for block in response.content:
    if block.type == "text":
        print(block.text)
```

The team planned to add tools next, so they noted how effort affects tool use. It changes both the calls and the explanations around them. Lower effort tends toward fewer calls, several operations combined in one call, action without preamble and terse confirmations. Higher effort might bring more calls, a plan explained in advance, detailed summaries of changes and more comprehensive code comments.